File creation in the Claude app also covers visuals. Claude can create a GIF, such as a graph of revenue growth based on an Excel file, and place it in a presentation. It can batch add images to a range of file types, so uploaded slides can come back watermarked and ready for clients. It can also graph with matplotlib when given a prompt like this one:

```
Plot monthly revenue for Q3 2024 using matplotlib. add a trend line and highlight the highest month.
```